**Q: What's the easiest way to list all Claude Tag channels for one Slack workspace in Python? Will `limit` cut me off?**

Iterate over the list call. For the Claude Tag API (beta, Claude Enterprise organizations only), the SDK's auto-paginating iterator fetches more pages as needed, so `limit` doesn't cap the total:

```python
client = anthropic.Anthropic()

channels = client.beta.organization.claude_tag.slack_channels.list(
    slack_workspace_id="T01ABCD2EFG"
)

# Automatically fetches more pages as needed.
for channel in channels:
    print(f"{channel.id}: {channel.slack.channel_id}")
```

Here `slack_workspace_id` is a query parameter, so it takes Slack's own workspace ID. The `ant` CLI also requests additional pages automatically. With cURL, or with the CLI's `--format raw`, you request each page yourself by passing `next_page` as `page`.